One membership linking a service account to a workspace can be created through two Claude API routes, and the result is identical whichever is used. The route with the workspace in its path is `POST /workspaces/{workspace_id}/service_accounts`. Its counterpart, addressed from the service-account side, is `POST /v1/organizations/service_accounts/{service_account_id}/workspaces`, known as Add Workspace To Service Account.